With eight new students arriving and fourteen open matters, a clinic professor asks whether the tool that writes her transition memos could also decide who takes which case. The `/semester-handoff` skill in Anthropic's claude-for-legal legal-clinic plugin leaves that choice with her. Its instructions state: "Professor assigns. Skill records what the assignment is; doesn't pick." When it maps outgoing owners to incoming ones, it writes the incoming student's name if the assignment is known and otherwise marks the case "TBD — professor to assign". Those cases appear in the Unassigned section of the cohort summary, and she assigns them before the next semester. The skill's part is to record each assignment, while the decision about who takes which case stays with her.